**Decision guide: matching a need to a Claude product update**

This guide covers four product updates that Anthropic announced for Claude. Find the need, then check the condition attached to it.

**You would rather speak than type.** Anthropic announced an update for talking instead of typing with Claude in more apps and languages. It lets you dictate in almost any app on your computer, have Claude help you write, and translate conversations out loud. The coverage is "almost any app," which stops short of every app.

**You want something custom on your phone or tablet Home Screen.** Ask Claude to build a widget. This works for iPhone, iPad, and Android. The feature is in beta on the Pro, Max, and Ultra plans, and you need to update the Claude app to get started.

**You suspect a coworker has already made what you need.** Look at the new Explore page for Claude artifacts, which helps your team find what coworkers share and build on it. A public page for ideas came with the same announcement.

**You have a pull request waiting for review.** A pull request is a proposed code change submitted for review, and Claude Ship is the update that addresses it. Claude can review pull requests and fix them. It can also approve them, but only those that your team's policy allows.

As a quick check on setting, dictation applies to apps on a computer, widgets apply to mobile Home Screens, and both the Explore page and Claude Ship concern work within a team.